**Dialogue: planning a reorder assistant with Claude's thinking and tools**

**Priya:** Our assistant looks up stock, checks a supplier, then proposes an order. Can Claude reason after each lookup, and not only at the start?

**Tom:** On Claude Platform, thinking, which is Claude's reasoning before it responds, combines with tool use. Claude reasons between the calls and carries that reasoning into the following turn. Anthropic's example "Build an agent that thinks across tool calls" builds a small inventory agent that way.

**Priya:** What does our loop have to do?

**Tom:** Send blocks back. The reasoning shows up in `content` as `thinking` blocks and `redacted_thinking` blocks. We return each assistant turn untouched, signatures included. A block rebuilt without its signature gets a 400 `invalid_request_error`, and a thinking block can't be written by hand or placed in a `user` message.

**Priya:** Anything else specific to tools?

**Tom:** Three topics to study before we ship: changes during a turn, tool choice, and where thinking appears in the loop.

**Priya:** Buyers will want to see why it chose a quantity.

**Tom:** Then we stream. The example "Streaming thinking summaries" shows the thinking summary on arrival and the answer afterward. We set `display` to `"summarized"` in `thinking` to get the text.

**Priya:** Will it trickle in live?

**Tom:** On Claude Opus 5.6 and Claude Sonnet 5.6 each summary comes once the reasoning has ended, and no setting alters that. Thinking titles, in beta under `thinking-display-titles-2026-12-01`, can replace summaries to show what Claude is working on. Only streaming requests get them, and not every block has one. Our proxy should also reset its timer on every event, or use a longer timeout.